A backend engineer named Tobias has been writing conditional logic that scans each chat message for keywords and then guesses which function to run. The rules keep missing cases, and he would rather have the AI judge when a function is needed.

Tools in an MCP (Model Context Protocol) server fit this goal. A tool is a function the server offers, and it is model-controlled, which means Claude alone is in charge of it. Claude decides when to call the function, and Claude uses the result directly to accomplish its task. Tobias can expose his functions as tools on his MCP server and leave the choice of when to call them to Claude, instead of having his keyword rules make that decision.